From $5M annually to a fraction of that figure: this is the drop in enterprise brand compliance costs that Anthropic reports in its customer case study on brand.ai. The case study gives no exact number for the new cost and describes it only as a small fraction of the original. It also says consistency improved for those enterprise clients. The savings are credited to the brand management platform that brand.ai built on Claude.